Three reads go out when an advisor picks the custodian as book of record and the portfolio system doubles as an alts platform: a shared-group read to the custodian, a narrowed read to the portfolio system, and a read to that same platform for the held-away alts check. Balances and a household total for reconciliation are never part of the narrowed request. Before the advisor gives that answer, neither system's copy of the overlapping data may be read, by subagent or inline. The rule is written into `/pre-meeting` in Claude for Financial Advisors, Anthropic's plugin.